GitHub-rendered Markdown blocks the `claude-cli://` scheme that Claude Code deep links use to open a terminal session from a URL. When such a link appears in a GitHub README, issue or wiki, readers see the label text alone and have nothing to click. The workaround is to put the deep link in a code block, so that readers can see the URL and paste it into their browser's address bar.